**ZoomVideoSDK.Win32: low-severity review findings**

ZoomVideoSDK.Win32 is the native C++ sample covered by the Zoom plugin's "UI Integration Guide for Zoom Video SDK Windows". The guide's production quality review lists three low-severity issues in it. A global pointer at line 22 of `main.cpp` has no thread safety, and the recommendation is a mutex or making the pointer thread-local. An arbitrary `Sleep(100)` follows initialization at lines 366-367, where a callback-based readiness check is recommended instead. Finally, `main.cpp` has no `WM_DESTROY` handler, and the review advises adding cleanup in `WM_DESTROY`.